**Original sign-up date versus latest change in Claude Academy**

When a Claude Academy enrollment's status or badge changes, or a member moves the enrollment to your organization, the Admin API reflects that moment in `updated_at`. That timestamp takes whichever is most recent among those events and the time Claude Academy recorded the enrollment. The member's first sign-up is tracked separately, and for courses begun on the former course site, Skilljar, it keeps that site's date. Read it from `created_at`.